**Sending a version, beta name or workspace ID when listing sessions**

When a request for Managed Agents sessions on the Claude API needs to state an API version, name a beta or give a workspace ID, each value travels in its own header. A version such as `2026-10-21` goes in `anthropic-version`. Beta names such as `managed-agents-2026-04-01` go in `anthropic-beta`, which takes an array. A workspace ID goes in `anthropic-workspace-id`. The beta List Sessions endpoint, `GET /v1/sessions`, marks all three as optional.